**I shared a Claude chat with a friend yesterday and kept talking to Claude afterward. I assumed the link was live, but she says she can't see the new stuff. Is it broken?**

It's working as designed. A shared Claude chat is a snapshot, not a live feed. It holds every message that was sent before you shared the chat, along with any artifacts from that part of the conversation. Anything you write after that point stays private.

To let your friend see the newer messages, open the chat's share dialog and click "Update shared chat." Until you do that, the later messages remain out of the snapshot she is viewing.